# Questions about organizing Claude Code plugin eval cases

These answers apply to cases run by `claude plugin eval` in Claude Code v2.1.269 or later. A case is a directory containing `prompt.md`, `case.yaml`, or both, with at least one grader (a pass/fail check).

**How do I run only part of a suite?** Use `--case` with a glob, which is matched against each case's `name`, or use `--tag`. A case with no `name` in its `prompt.md` frontmatter takes the name of its directory, and the report keys on that same value. With `--tag`, a case runs when any one of its `tags` matches. The list is empty by default.

**Can a case start in the middle of a conversation?** Yes. Point `context.history_file` at a `.jsonl` transcript in the case directory. The run resumes that transcript and the case's prompt becomes the next user turn.

**How does Claude get reference material?** List directories inside the case directory under `context.add_dirs`. Access is read-only. Like `history_file`, this field is available in `case.yaml` alone.

```yaml
schema_version: "1.1"
name: follow-up
context:
  history_file: first-turns.jsonl
  add_dirs: [reference]
```

**Which file wins when both exist?** `prompt.md` frontmatter overrides matching `case.yaml` fields, and its body is the prompt. `disallowed_tools` behaves differently, because the lists from the two files are combined.

**Where do graders from both places end up?** Those listed in `case.yaml` come first, and `graders/*.md` files are added after them.

**Is `prompt.md` mandatory?** No. Write the prompt in `execution.prompt` and list the checks under `graders`. Each entry needs a `name` alongside the keys that a grader file's frontmatter would hold. An `llm` grader, which has no file body in this layout, takes its rubric in `criteria`.